What ties an OAuth token in a Claude Managed Agents vault to a particular MCP server? The credential states the server's address itself, next to its access token, expiry and refresh settings. In Go these are `MCPServerURL`, `AccessToken`, `ExpiresAt` and `Refresh`. They are handed to the `Auth` field through the `OfMCPOAuth` variant of `anthropic.BetaVaultCredentialNewParamsAuthUnion`, in a struct called `anthropic.BetaManagedAgentsMCPOAuthCreateParams`. Below, `refreshParams` stands for a prepared `anthropic.BetaManagedAgentsMCPOAuthRefreshParams` value.

```go
oauth := &anthropic.BetaManagedAgentsMCPOAuthCreateParams{
    MCPServerURL: "https://mcp.slack.com/mcp",
    AccessToken:  "xoxp-...",
    ExpiresAt:    anthropic.Time(time.Date(2026, time.April, 15, 0, 0, 0, 0, time.UTC)),
    Refresh:      refreshParams,
}

params := anthropic.BetaVaultCredentialNewParams{
    Auth: anthropic.BetaVaultCredentialNewParamsAuthUnion{OfMCPOAuth: oauth},
}
```